A repo at `https://github.com/owner/repo`, mounted in a Claude Managed Agents (beta) session with no location specified, ends up at `/workspace/repo`. The default pattern is `/workspace/<repo-name>`. A developer who wants the clone somewhere else in the container can set the location on the `github_repository` resource through its optional `mount_path` field, as in this Python entry:

```python
import os

resource = {
    "type": "github_repository",
    "url": "https://github.com/owner/repo",
    "authorization_token": os.environ["GITHUB_TOKEN"],
    "mount_path": "/workspace/src",
}
```